A telecom company has two services watching its Claude extensions, one in Go and one in Java. Both need to answer a simple question: will staff normally move to the newest build by themselves, or has a specific build been fixed in place?

The Claude Enterprise Plugins API exposes this on each plugin as `served_version_pinned`. Its default is `false`, which means the served version (the one members get) normally follows the newest version. A value of `true` means the plugin is pinned to a version.

The spelling depends on the SDK language:

| SDK | Field name |
| --- | --- |
| Java, PHP | `servedVersionPinned` |
| C#, Go | `ServedVersionPinned` |

Each service fetches the plugin, which corresponds to `GET /v1/organizations/plugins/{plugin_id}`, with an Enterprise Admin API key carrying `read:plugins`. The Go service reads `ServedVersionPinned` and the Java service reads `servedVersionPinned`.